The export menu in a construction-estimating app offers four choices: slides for the client pitch, a cost sheet, an editable proposal and a fixed copy to print. The developer needs Claude to create the right kind of file for whichever button was pressed.

Anthropic-managed Agent Skills cover all four, and the `skill_id` field of a `container.skills` entry in the Claude Messages API chooses among them. Use `pptx` for a PowerPoint presentation, `xlsx` for a spreadsheet, `docx` for a Word document and `pdf` for a PDF. A Python lookup connects menu to Skill:

```python
SKILL_FOR = {"pitch": "pptx", "costs": "xlsx", "proposal": "docx", "print": "pdf"}

container = {
    "skills": [{"type": "anthropic", "skill_id": SKILL_FOR[choice], "version": "latest"}]
}
```

Whichever Skill is chosen, the call also needs the code execution tool in `tools` and a model that supports it.